"Never disclose confidential AcmeTechCo information." is the confidentiality rule in the AcmeBot role prompt, Anthropic's enterprise chatbot example for Claude. It is one of the rules for interaction in the user turn. The prompt backs the rule with a scenario guideline that supplies wording for the moment someone asks about the company's intellectual property:

```text
- If asked about AcmeTechCo IP: "I cannot disclose TechCo's proprietary information."
```

The rule states the prohibition, and the sample reply shows the refusal in character.